To show how a trial unfolds, Claude draws a flow diagram in plain text. It starts at screening, noting duration and activities such as eligibility assessment, then shows randomization and its allocation ratio (for example 1:1) when the design is an RCT, a randomized controlled trial. Each arm appears with a label, enrollment target, intervention details and treatment length. Assessment points like Baseline, Week 4, Week 12, End of Treatment and Follow-up visits are labeled, followed by follow-up with its key assessments and a marked study end. Anthropic's clinical-trial-protocol skill (anthropics/healthcare on GitHub) calls this the Schema, Section 1.2.